**`/status` in Claude Code: the row about features turned off**

The `/status` command in Claude Code received a new row in version 2.1.326, released November 16, 2026. The row says when features are being turned off by the provider or by an environment variable. `DISABLE_TELEMETRY` was the example given of a variable that can have this effect.

```
/status
```